# Estimating an Inference hooks integration: a conversation between two engineers

Priya had been asked to size the work for her company's Claude Enterprise organization, and she brought a one-line ticket to Marco: "Integrate with Inference hooks."

"What do we actually ship?" she asked.

"A server," Marco said. "The integration is the AI security server that Inference hooks call when they need a verdict. Claude waits on checked content until we say allow or deny."

"One endpoint, then. Parse something, return something."

"Those are the first two tasks, and both have defined shapes. There's a request schema for what we receive and a separate verdict schema for what we send back. We code against each."

Priya added two lines. "How do we know a call is genuine?"

"Requests are signed, and our server verifies the signature on what it receives. The secret comes from **Request signing** in the Inference hooks settings, and it's revealed only once."

"Three tasks. Done?"

"There's a fourth: operational semantics. Schemas and signatures don't tell you how the feature behaves when things go wrong. Sustained failures on our side trip a circuit breaker, and after that the **Failure handling** setting decides what happens to every inspected request. An HTTP `413` from us counts as a failure. Rotating the secret is an immediate cutover, yet requests signed with the old one can still show up briefly."

"Can I prototype on my laptop through ngrok?"

"No. Anthropic's network policy blocks reverse tunnels. Host it on a domain we control, HTTPS on port 443, with no redirects. Then ask an Owner to turn on **Enforce verdicts** with **Mode** set to **Shadow mode**, where we return real verdicts and a deny blocks nothing."

The ticket left the room as four work items plus hosting.